A `null` value in the `diagnostics` field of a Claude API response `Message` has three possible origins. The request may have omitted the `diagnostics` object, which is the opt-in for cache diagnostics. It may have sent `previous_message_id` as `null`, as a first turn does when there is nothing to compare. Or the comparison found that nothing diverged before the last cache breakpoint. Knowing what the request sent tells these cases apart.